**Porting an EFS status check from Ruby to Java and Rust**

*Our Ruby code tests a user profile's Enterprise Frontier Safeguards (EFS) status for `nil`. What's the equivalent elsewhere, and what makes it empty anyway? I inherited this.*

On Claude Platform the status field is `programs.efs`, spelled `Programs.Efs` in C# and Go. Its empty value is `null`, which each SDK language writes its own way:

- Ruby: `nil`
- Java: `Optional.empty()`
- Rust and Python: `None`

The value is empty if your organization isn't set up for programs, or if the customer isn't marked as eligible for EFS. Treat it as "no status" in the ported code, because an empty value doesn't say whether Anthropic declined the user profile.